Ephemeral mode, Tier 1a of the Claude Cookbook recipe "Hosting your agent", runs the Python Claude Agent SDK research agent a single time in a Docker container. The `ANTHROPIC_API_KEY` comes from the gitignored env file `hosting/.env`, and the question arrives in the `PROMPT` environment variable. The container prints the result and exits, with no server and no state.

```bash
docker run --rm --env-file hosting/.env \
  -e PROMPT='What is the Claude Agent SDK, in one paragraph?' \
  research-agent
```

The hosting layer defaults to `claude-sonnet-4-6`; setting `MODEL=claude-opus-4-6` in the env file switches the model.